Every request from a museum audio-guide chatbot began failing with a 400 error after the team moved it to Claude Mythos 5.2 on Amazon Bedrock. The only unusual thing in the payload is one setting at the top of the request, added so that the long exhibit catalogue gets reused between turns.

That setting is top-level `cache_control`, which turns on automatic prompt caching. Bedrock's `bedrock-runtime` endpoint rejects it with a 400, and `bedrock-runtime` is the only Bedrock endpoint that serves Claude Mythos 5.2 and Claude Fable 5.2. Switching endpoints is therefore not an option for these models.

The fix is to remove `cache_control` from the top level of the request and use explicit cache breakpoints, where the developer marks the caching points in the prompt directly. For this chatbot, that means marking the catalogue content for caching.